**A Purview label with no tenant ID (Inference hooks file checks, beta)**

Code on a Claude Enterprise organization's AI security server that compares a label's tenant has to allow for a missing value. When a Microsoft Purview Information Protection label fails to name exactly one tenant as a GUID, the file frame reports it like this:

```json
{
  "type": "mip",
  "label_id": "33333333-3333-3333-3333-333333333333",
  "entra_tenant_id": null
}
```

The label's own ID is always a string, written as a lowercase GUID without braces, and a tenant ID follows that format when present. The nullable field is `entra_tenant_id`, on a label whose `type` is `"mip"`.